Near the end of the month, a backend engineer is watching his usage closely. He is tempted to point Claude's many-agent mode at the whole monorepo but worries about what it will cost and whether it might start running without warning.

Anthropic addresses both worries for dynamic workflows in Claude Code, the feature in which Claude runs tens to hundreds of parallel subagents in a session. It warns that dynamic workflows can consume substantially more tokens than a typical Claude Code session, and so it recommends starting on a scoped task to get a feel for usage in one's own work. For him, that means trying a single module before the whole repository. There is also a checkpoint: the first time a workflow triggers, Claude Code shows what is about to run and asks the user to confirm.